"scope" is the component of the FDE App plugin that specifies and rolls out a change, according to the plugin's Claude marketplace listing. The listing names its outputs as Technical Scopes a builder can follow, eval plans for anything with AI in it, release gates, rollout and training plans, and checks after go-live.